An uninstall in Claude Code can succeed and still leave a plugin's options, secrets and data directory in place. One cause is that, after removing the plugin from the chosen scope, Claude Code can't read back its list of installed plugins. Another scope might still have the plugin, so all three are left alone, and the output says what remains and how to remove it. From v2.1.282, `claude plugin uninstall --json` labels this case with `savedKept: "install_records_unreadable"`.